To keep a freight quoting service flexible, its developer lists backup models alongside the main one in each Claude Messages API request. Once he lets Claude kick off slow carrier lookups that answer later, requests fail with a 400 error containing `uses async tools, which that model does not support`, although the main model handles the feature.

The backup models sit in the `fallbacks` list. The slow lookups use async tools: a request uses them when it has the wait tool, a running result, or a late result. In such a request, every model in `fallbacks` has to support async tools, and one unsupported entry is enough to cause the error.

He checks each fallback model and either removes an unsupported one or replaces it with a model that supports async tools. If no model remains, he leaves `fallbacks` out of the request.